**Are credentials that self-hosted Claude Managed Agents saves in Postgres encrypted, and do I need to arrange that myself?**

They are encrypted with `CMA_STORE__CREDENTIALS_ENCRYPTION_KEY`, 32 random bytes in base64, which the Docker Compose and Kubernetes installs set. The key is environment only: a server that finds it in the settings file doesn't start.

With `store.backend: postgres` and no key, startup fails unless `store.allow_unencrypted_credentials` (default `false`) is `true`, and the server then stores credentials in plain text. That flag doesn't lift the requirement if the database has ever had a key, you use Docker Compose, you set `git.allowed_hostnames`, or you store OAuth credentials without a secret manager. Losing or overwriting your only copy of the key loses the credentials that it encrypted.